**Q: GREEN, YELLOW, RED in the commercial-legal NDA triage: what is each supposed to mean?**

In the nda-review skill of the commercial-legal plugin, part of Anthropic's claude-for-legal repository, each color maps to a different amount of legal attention for a non-disclosure agreement (NDA). The stated goal is that a GREEN NDA "should need nothing more than a signature." A YELLOW NDA needs a lawyer's eyes on one or two specific things, and a RED NDA stops before anyone wastes time on it.

The skill states its premise this way: "Most inbound NDAs are fine. A few have landmines." It aims to sort them in under a minute so that legal reads only the ones that matter.